A freight-quoting service must run its rate calculator for each incoming request. The developer, who uses Claude Opus 5 on the Claude API, keeps adding capital letters and firmer wording to the system prompt, then retries whenever a reply arrives without a calculation.

Prompt wording steers how readily Claude Opus 5 calls tools. An instruction such as "Always call a tool first before responding." pushes strongly, but it still relies on prompting. To require a tool call, he sets the `tool_choice` request parameter. Left unset, that parameter defaults to `{"type": "auto"}`, which lets the model decide on each turn whether to call a tool or answer directly, and that default is why prompt text alone was carrying the requirement. Once the call arrives as a `tool_use` block, his application runs the calculator and returns the quote in a `tool_result` block.